A fitness-wearables company's parser accepts new event kinds without complaint, yet it still throws away some records. The cause sits one level down: it compares certain fields with a short list of values copied from a sample and rejects the rest.

The records are Security posture activities from the Compliance API Activity Feed. A sample includes these fields:

```json
{
  "control": "directory_sync_enabled",
  "action": "attested",
  "status": "accepted_risk"
}
```

`control` names a recommended setting or practice, `action` says what happened to its attestation (a person's recorded statement about the control), and `status` is the attestation's value. These are not the only values, and Anthropic's Security posture events reference lists more.

Tolerating an unknown `type` is not enough. A feed handler should also pass through field values that it does not recognize, including those in `control`, `action` and `status`, so the activity is kept.